Async tool support on the Claude Messages API is limited to select models, with a list that differs by platform. The feature lets an application report a slow tool call as running and deliver its result later. It is offered on the Claude API, Claude Models on Google Cloud (Anthropic managed and Google managed), Microsoft Foundry (hosted on Anthropic and hosted on Azure), Amazon Bedrock, Amazon Bedrock (bedrock-runtime), and Claude Platform on AWS. The bedrock-runtime offering works through InvokeModel only, not Converse, and isn't available in AWS GovCloud.